I'm new to this plugin. Before it gathers everything for a client meeting, does it tell me what's missing, or do I have to notice that myself?

It tells you. The `/pre-meeting` skill in Anthropic's Claude for Financial Advisors plugin has Claude say what it is about to gather and why, so the pull doesn't look like a silent hang. In the same message Claude names the sources whose tools it looked for and didn't find, and offers to connect them, because advisors don't notice gaps on their own. The offer never blocks the work. An unconnected custodian (source 3) and the research platform are left out of that line. If you have already said you don't have a provider, Claude doesn't raise it again, and no "connect this" language stays in the document.